`account_deleted`, the three trusted-device types (`trusted_device_enrolled`, `trusted_device_credential_rotated`, `trusted_device_revoked`), the three step-up verification types (`step_up_authentication_succeeded`, `step_up_authentication_failed`, `step_up_credential_enrolled`), and `claude_user_settings_updated` belong to a member's account in the Compliance API Activity Feed. Like email-link sign-ins, social sign-ins, and sign-outs, they carry a `null` `organization_id`. The exception is any `claude_user_settings_updated` entry that has an `organization_id`: it belongs to that organization, and account-level rules do not apply to it.